Anyone expecting full copies of their artifacts in exported Claude data will find links instead. An artifact's text, its files, its comments, its earlier versions, and files uploaded to it all stay out of a Claude data export. What may accompany each link is descriptive detail: title, description, type, dates, view counts, and the number of people it's shared with. Anthropic is also taking artifacts' saved data out, so it may appear only for users whom the change hasn't reached yet.